Solve Intelligence, a company that builds patent AI with Claude, has customers who reported efficiency gains averaging around 60% across patent workflows. Some of them reported gains of more than 90%. Anthropic's case study notes that the result depends on the workflow and on how each team uses the platform. Firms put the added capacity into higher matter volume, faster turnaround and more time with clients.